**Q: Porting our MCP integration from the Anthropic TypeScript SDK to C# and Go. Which failure do I handle when a conversion helper meets something Claude can't accept?**

The name changes by language. The client-side MCP (Model Context Protocol) helpers, which convert MCP tools, prompt messages and resources into Claude API types, fail with `UnsupportedMCPValueError` in TypeScript and Python. In C#, as in Java, the exception is `AnthropicInvalidDataException`. Go calls it `UnsupportedValueError`.

Delivery differs as well: Go returns the failure as an error value, while the other SDKs throw it.

The trigger is the same everywhere. The MCP value isn't supported by the Claude API, which can happen with an unsupported content type, an unsupported MIME type, or a resource link.